**Q: Our nonprofit has the Claude for Nonprofits plugin, and I want staff to be able to ask Claude whether something is allowed under our AI rules. Does anything need to be switched on first?**

Yes, two things. The Claude for Nonprofits plugin needs both Skills and Cowork turned on for your organization. Cowork is the mode in which someone gives Claude an entire task and Claude carries it out across that person's files and connected tools. The plugin comes installed by default for verified nonprofits, and it includes an AI use policy lookup skill: a staff member asks "can I use Claude for this?" and the reply comes from your own rules. Having only one of Skills and Cowork enabled doesn't meet the plugin's requirement.